**I treat `processed_at: null` as "just sent" for everything I post to a Managed Agents session. So every echo starts out null, correct?**

Not every one. In Claude Managed Agents, `processed_at` is the ISO 8601 time at which an event finished processing. On events you send, it is `null` while the event is still queued behind earlier ones. Three event types are exceptions:

- `user.define_outcome`
- `user.custom_tool_result`
- `user.tool_result`

These are processed on receipt, so they are echoed back with `processed_at` already populated. Code that waits to see `null` first and a timestamp later won't observe that change for these three types.